Agents, environments, sessions, and events are the four core concepts of Claude Managed Agents, the product that runs Claude as an autonomous agent. The basic cycle has three steps. You define an agent, you start a session, and you exchange events with the agent while it works.